**Letting a Claude Managed Agent install packages on a limited network**

Some jobs require the agent to install a dependency in its sandbox before it can run code. In Claude Managed Agents, that does not call for switching the environment to `unrestricted` networking, which is meant for hosts that cannot be listed in advance. Keep the environment's networking at `limited` and permit package installation with the dedicated setting, `allow_package_managers`:

```yaml
allow_package_managers: true
```